# A conversation about picking a schedule

Two engineers are setting up a scheduled deployment, the Claude Managed Agents (beta) feature that starts agent sessions on a recurring schedule.

**Junior:** I want the inventory agent to start at 2:30 every morning, Los Angeles time. What goes in `expression`?

**Senior:** Standard POSIX cron, five fields: `minute hour day-of-month month day-of-week`. Minute comes first, so yours is `"30 2 * * *"`. The Claude Console can generate an expression for you and validate one you wrote.

**Junior:** And `timezone` is just an offset?

**Senior:** No, it takes an IANA identifier, here `"America/Los_Angeles"`. The schedule is matched against the literal wall clock in that zone. For example, `"0 20 * * *"` in `America/New_York` fires at 8:00 PM local time under EST and under EDT alike.

**Junior:** That sounds like what I want.

**Senior:** Mostly, but your hour is a problem on clock-change days. When clocks spring forward, a local time that doesn't exist that day, such as 2 AM, is not triggered. When clocks fall back, a local time that occurs twice fires twice.

**Junior:** Inventory can't be skipped, and it shouldn't be doubled either.

**Senior:** Then you have two options. Move the job out of the 1–3 AM local window, say to `"30 4 * * *"`, or define the schedule in UTC.

**Junior:** I'll take 4:30. How do I check later that it tried to start?

**Senior:** Look at the deployment runs. Each attempt to trigger creates one, including failed attempts such as an archived `environment` or rate-limited session creation. They show trigger results separately from the session lifecycle.